Picture a Claude Platform workspace whose key was disabled on Friday and turned back on Monday. The requests that failed over the weekend are not retried, and those days count toward the workspace's retention periods, which never stopped running. Turning the key back on is one valid fix, and restoring Anthropic's access to the key is the other. This is how recovery works for a customer-managed key (CMEK), the encryption key held in your own key management service, after it has been revoked or disabled.